Kenji connects a school's staff roster to an assistant and asks what his tool should say when the upstream service refuses a request. A bare status number tells the model nothing about its next step.

An error thrown in an MCP tool handler reaches the model as the tool result's text. For that reason, the SDK v2 example server in Anthropic's mcp-builder skill (anthropics/skills repository) maps HTTP statuses to recovery advice in a function called `httpErrorMessage`:

- 401: "The Example API rejected the API key. Check that EXAMPLE_API_KEY is valid."
- 403: "Permission denied: this API key cannot access that resource."
- 404: "Not found. Check the ID; example_search_users returns valid user IDs."
- 429: "Rate limit exceeded. Wait a minute before making more requests."

Any other status falls to a default that reports the code: `The Example API returned HTTP ${status}.` The 404 message names the search tool that supplies valid IDs.